**Q: If I name no dates, the Common Room manager-report skill defaults to the last full week. Correct? And how are other periods handled?**

Correct. The manager-report skill in the partner-built Common Room plugin defaults to the last full week, Monday to Monday, unless asked otherwise, on the reasoning that managers think in weeks.

Claude passes the user's zone as `time.timeZone`. Calendar periods such as "this week" or "last month" use `start` and `end`, each with the zone's offset at that edge, and the end is exclusive. Those two offsets can differ when the period crosses a daylight-saving change. Rolling periods use `range` instead, with values such as `P7D` or `P30D`. The maximum window is one year.